A quality engineer reviewing a draft quote finds that one dimension on the customer's print has no stated limit on how far it may vary. He asks whether the AI could simply supply the usual figure. Under the customer-inquiry-intake skill in Anthropic's Claude for Manufacturing plugin, which extracts requests for quotation (RFQs) into an intake form, it may not.

The skill tells Claude: "Never infer a tolerance from a drawing", and the same ban covers a photograph of a drawing. A second rule backs this up, since a `specs` entry with no source reference is not permitted. An inferred tolerance would have no file or page to point to. The skill requires every extracted field to carry the file and page it came from, so that an estimator can verify it without re-reading the package.